**The idle reason depends on the state of the scripts**

The idle event's reason after a stop, in a Claude Managed Agents (beta) session with async tools, reflects what the scripts are doing. With no script open, it is the stop's own reason, such as `budget_reached` or `retries_exhausted`; after a refusal it can be `end_turn`. With a call waiting on you, it is `requires_action`. As for timing, a thread that gets no message goes idle once each script has ended or needs an answer. An error that comes as a thread starts to run again is an exception to that timing.